Mei taught herself to program last year, speaks English as a second language, and has never posted in a public software project. She found a small bug while using the Anthropic SDK for Rust, the library that gives Rust applications access to the Claude API, and wonders whether a beginner like her is welcome to take part.

The Code of Conduct in the anthropics/anthropic-sdk-rust GitHub repository answers her directly. It commits the project to "a welcoming and respectful environment for everyone who participates in this project." The commitment holds regardless of age, body size, disability, ethnicity, gender identity and expression, level of experience, nationality, personal appearance, race, religion, or sexual identity and orientation.

Level of experience and nationality are both on that list, so the project's stated commitment covers Mei's situation. The repository's README invites bug reports through filing an issue, which is how she can raise hers.